`POST /v1/oauth/token` is the Claude API endpoint where an Azure Kubernetes Service (AKS) pod using Entra Workload Identity trades its Microsoft Entra token for an Anthropic access token. This trade is the Anthropic-side step of Workload Identity Federation (WIF). To verify a new setup, run the exchange from inside a labeled pod. When everything is configured correctly, the endpoint answers with status `200`, and the response contains an `access_token` that begins with `sk-ant-oat01-` along with an `expires_in` value counted in seconds.